**Producer profiles for a wine importer**

Before each buying trip, a wine importer's Claude API tool researches growers, vintages and regions. It runs with `output_config.effort` at `high`, and the buyer suspects the profiles would read just as well for less money.

Effort scales thinking and tool-call depth without changing the model, on models that expose the parameter. For research and knowledge work, Anthropic's runs showed nearly flat curves. `medium` matched the accuracy of `high` for noticeably less, and `high` bought nothing measurable over `medium`. `low` took a third to a half off cost per task and gave up a few points. Lower effort is also faster.

These figures are directional and vary by model and workload. The importer should replay sample profiles at each level, changing only `output_config.effort`, using a separate session per level and only the levels that the model accepts with its `thinking` setting.